**Q: New admin here. How does zero data retention work when people reach Claude Code via Claude Enterprise, and where would I start?**

Claude Enterprise has its own offering for this, named ZDR for Claude Code on Claude Enterprise. ZDR stands for zero data retention, meaning prompts and responses aren't stored at rest after the response is returned, except where needed to comply with law or combat misuse. The offering is separate from the Legacy ZDR arrangement for the Claude API, and it covers your Claude Code use only once Anthropic has enabled it for your organization.

Start at code.claude.com/docs/en/zero-data-retention, which explains which features are disabled and how to request enablement. If metrics logging is enabled in Claude Code, productivity data such as usage statistics is exempt from ZDR and may be retained.